**What should the update request contain when I move an agent to a new model?**

*I'm new to Claude Managed Agents. To upgrade, do I just send the new model name? My agent runs in fast mode and I've also rewritten its prompt.*

Send `model` as an object that holds the new model's ID along with every setting you've chosen. In Claude Managed Agents (beta), an update to a new model replaces the whole `model` value, so omitted settings reset. The settings include `effort` (the effort level), `inference_geo` (a pin on where inference runs), and `speed`.

To stay in fast mode on a model that supports it, set `speed` to `"fast"`; left out, it becomes `"standard"`. Your rewritten prompt belongs in this same update, as does any change to the advisor, the second model an agent consults.